The calendar reminder at a library-consortium software vendor says that a certificate is nearing its 825-day limit. The administrator worries, because `egress-ca.key` was deleted after install, as instructed.

The certificate belongs to the egress gateway, the sandboxes' proxy in self-hosted Claude Managed Agents on Kubernetes. The old file isn't needed, because renewal creates the certificate authority and the gateway key again.

She waits until no session runs, then repeats the whole install step "Create the certificate authority and the gateway key". Her one change is to append `--dry-run=client -o yaml | kubectl apply -f -` to each of the four lines that run `kubectl create`, for example:

```bash
kubectl -n cma-server create configmap cma-egress-ca --from-file=ca.crt=egress-ca.crt --dry-run=client -o yaml | kubectl apply -f -
```

She deletes the new `egress-ca.key`, since its holder can impersonate any website to sandboxes, and restarts the servers and the gateway.